Two colleagues at a small software studio share an Anthropic workspace. One edits the prompt file of their finance chat demo, tries to publish it, and the terminal answers `refusing to apply`.

In the copilot-kit-ag-ui finance assistant quickstart (anthropics/claude-quickstarts), that message comes from `ant apply`, the command that creates the Claude Managed Agent and its cloud environment from the files in `agents/` and `environments/`. It means a resource was changed or archived in the Console.

A `--force` flag exists, but it is not the first move. The quickstart's `CLAUDE.md`, the project file Claude Code follows when walking someone through setup, tells Claude Code to show the user the reason before reaching for `--force`. The colleague therefore reads why the command refused, and then decides what to do.